**Decision Guide: What to Do at Each Point in a Claude Cowork Task**

Delegating to Claude Cowork runs as a loop of prompting, answering questions, steering and reviewing. It works like briefing a capable colleague who goes away and returns with finished work, so several habits from chatting with a chatbot need to change. This guide covers the choices that come up between submitting the prompt and receiving the result.

**Claude asked a question before doing anything. Should I be concerned?**
No. Most non-trivial Cowork tasks begin with one or two clarifying questions. A chat lets context arrive turn by turn, but a Cowork task ends in a completed artifact, so Claude raises gaps in its understanding before it dives in.

**How should I answer?**
If Claude shows a couple of options and one fits, click it. If none fits, write your own answer in your own words.

**Claude is working, and I can see it drifting. Do I wait or interrupt?**
Interrupt. Signs of drift include the wrong source, the wrong format and the wrong tone, and you will spot them by following Claude's plan and progress. Waiting for the end and regenerating is the chat reflex. Cowork is designed for mid-task corrections, and redirecting is cheap.

**The work is far from what I wanted. Is a redirect still the right move?**
When a run is substantially off, you can stop it altogether. Rewrite the prompt with what you learned from the attempt and start a new run.

**Claude says it is done. What now?**
Move to the last stage of the loop and review the finished deliverable.